**Q: Claude showed me multiple choice options and none of them fit. Am I stuck picking one?**

No. The clickable options are Claude's interactive inputs, which include multiple choice questions, multi-select options and ranking interfaces shown at the bottom of the chat when Claude needs more details from you. Using them is never required. You can type your response in the chat as usual instead of clicking or tapping.

Suppose Claude is helping plan a trip and offers several budget ranges, none of which matches yours. Write your actual budget as a normal message and send that in place of a selection.